**I keep my tool descriptions to a few words so they stay tidy. Is that good practice for custom tools in Claude Managed Agents?**

No, go much longer. For custom tools in Managed Agents (beta), an extremely detailed `description` is by far the biggest factor in how well the tool performs, since more context helps the agent decide when and how to call it. Target three to four sentences per tool, and write more for a complex one. Cover four things:

- What the tool does.
- When it should be used, and when it shouldn't.
- What every parameter means and how it changes the tool's behavior.
- Important caveats or limitations.